Serious production problems can be met with a PR that Claude opens for review, or with a pre-approved runbook that Claude starts. Each fixed incident and each type of vulnerability found becomes a new eval for the team. In Slack, the first responder to incidents is Claude Tag, acting under people's guidance and with their authorization. This describes Run, the most mature of the Crawl, Walk and Run levels, for the Maintain stage in Anthropic's "The path to an AI-native SDLC".